**`source: "sdk"` for MCP servers (TypeScript Agent SDK)**

`sdk` is the `source` value that the TypeScript Agent SDK reports for an in-process MCP server registered by the application itself. `source` is the field, on `McpServerProvenance` and `McpServerStatus` in Agent SDK v0.3.274 or later, that gives the origin of a server's definition. Only the SDK host application is able to register an in-process server. As a result, a configured server never reports `sdk`, regardless of the name it is registered under.